Eighty-four percent (84%) of real-world queries are beyond what basic AI chat applications can handle, by one product manager's account. Such questions call for comprehensive analysis of vast data spread over multiple documents, so finding and returning relevant text does not answer them. The figure and the explanation come from Divya Mehta of Hebbia, the knowledge work platform profiled in a Claude customer case study.